**Which things can Claude create in Shortcut through the plugin? I'd like the exact tool names.**

The Shortcut plugin's listing in the Claude marketplace shows nine tools whose names begin with `create_`. Four of them concern stories: `create_story`, `create_story_checklist_item`, `create_story_comment` and `create_story_link`. Two relate to epics, namely `create_epic` and `create_epic_comment`. The remaining three are `create_doc`, `create_iteration` and `create_label`. Going by those names, comments can be created on both stories and epics, while the checklist item and link tools are named for stories only.